**Turning on thinking in the Claude API tomorrow. Any defaults or restrictions that could surprise me?**

Two areas deserve a check. First, the display of Claude's thinking has defaults, so confirm them instead of assuming what the response will show. Second, using thinking brings limits that apply to the request.

On display, the bill is the same for every `display` value, so hiding the thinking text doesn't lower it. On request size, `max_tokens` is a hard limit on thinking and text together, and a value that's too low cuts off the answer. The API also adds a system prompt that supports thinking while thinking is active.